**Claude on Amazon Bedrock (`bedrock-runtime`): calls that take a user profile ID**

Claude on Amazon Bedrock, or `bedrock-runtime`, supports user profiles through the Messages API, `InvokeModel` and `Converse`, and streaming is included. User profiles also work on Claude in Amazon Bedrock, known as `bedrock-mantle`. Batch inference jobs are an exception: omit the user profile ID from them. Any request sent without the ID is not attributed to an end customer.